Large tool results, always-on context, workflows and max effort are the four things that Claude Code began warning about in version 2.1.299. Claude Code is the agentic coding tool from Anthropic that runs in the terminal and takes natural language commands. The place where these four warnings were added is its `/usage` command.